**Why a follow-up can take fewer lookups**

In an illustrative shop-stock agent on the Claude API, running `claude-opus-5-6`, the follow-up "How about MUG-9? Can both share one order?" triggers a single tool call, for MUG-9. The answer depends on supplier SUP-2 and the reasoning cites its 200-unit minimum, yet the supplier record is not requested. The agent had fetched it during the previous question about MUG-7, and the loop kept that output in the conversation. Tool output from past turns can be reused this way because it travels with each new request in the `messages` history.